A yoga studio runs classes over Zoom and wants software to analyze one chosen student's posture. The feed keeps jumping to the instructor whenever she speaks, which ruins the analysis. The studio's developer also wonders whether he can follow three students at once.

In March 2026, Zoom RTMS added a pattern called single individual participant video, which selects one participant's camera stream at a time. The media-types reference in the Zoom plugin for Claude names three uses for it: per-user vision processing, a moderator-selected camera feed, and deterministic participant focus instead of active speaker switching. The studio's case matches the first and third. The pattern begins with setting the video `data_opt` to `VIDEO_SINGLE_INDIVIDUAL_STREAM`.

Following three students simultaneously is not possible this way. The pattern is not a multi-participant subscription feature, and RTMS currently supports only one individual participant video stream at a time.